An open-source maintainer named Priya has just shipped a new version of her photo-editing app. Her users gather on Discord, and she needs a post that tells them what changed, who is affected and what they should do next.

The skill for this job is `discord-announcement-writing`, part of Discord Messages Skills by Automations.app, an independent plugin in the Claude marketplace that is not affiliated with Discord. It writes four kinds of Discord text: community announcements, release notes, product updates and important notices. It builds them on verified availability, impact and reader instructions, which matches Priya's three questions: what is really available, what effect it has, and what readers need to do. The plugin is instruction-only and does not connect to an account or send anything, so Priya posts the finished release notes herself.